# Design note: reusing one bucket for a second EFS workspace

**Context.** An organization on Claude Models on Google Cloud (Anthropic managed) already runs one workspace that sends data to its Cloud Storage bucket. It now wants a second workspace with Enterprise Frontier Safeguards (EFS), a beta feature covering all requests to all models in the workspace. An organization that already has a bucket is allowed to use it again, so the team plans to.

**The risk window.** A saved bucket selection has to take effect first. Before it does, the workspace's Sealed Safety Data, one of the data types that EFS directs to your bucket, might be written to Anthropic-managed storage. Having a Legacy Zero Data Retention (ZDR) arrangement doesn't rule this out. The new workspace therefore takes only non-sensitive test requests during the window.

**The usual signal.** With a bucket that no other workspace feeds, the team would wait for the first new object under `safeguards-data/slab/` in the organization's folder, let 10 more minutes pass, and hold real traffic on its existing workspaces throughout.

**Why the signal fails here.** The first workspace already sends data to this bucket. New objects therefore don't establish that the second workspace's change took effect, and a 10-minute timer started from one of them settles nothing.

**Decision.**

1. Send only test requests, each with the second workspace's ID.
2. Confirm on the Claude Console's Workspaces page that **Cases, transcripts** under **Data retention** shows the bucket.
3. Ask the Anthropic account team before any real traffic moves.
4. When traffic does move, have the services use the second workspace's ID in every request meant to be covered by EFS there.